`iq_team:read` is a Zoom classic OAuth scope described as "Get team info in User level", and it covers only List Account Teams and that API's deprecated version. `iq_team:read:admin`, described as "Get team info", reaches further. In the Zoom plugin's `classic-scopes.md` reference (anthropics/knowledge-work-plugins), the admin scope lists both List Account Teams versions and adds Get Team Detail, List Team Managers, List Team Members and List Unassigned Team Users.